**Q: A developer on our Claude apps gateway got only `upstream rate limit exceeded` from our Bedrock upstream. Where did the real error text go?**

It's in the gateway's operational log. Upstreams other than `provider: anthropic`, Amazon Bedrock among them, can name your account IDs, role ARNs, and project IDs in their error text, and the gateway records that full text in the log. For any status other than `400` or `413` from those upstreams, the developer sees generic per-status copy. `upstream rate limit exceeded` is the copy for a `429`, and the upstream's status code is kept.

Anthropic API upstreams are handled differently: their error body reaches the developer unchanged.